**What an MCP App is best for**

An MCP App, an interactive interface inside a Claude conversation, works best for a task the user can finish without leaving that conversation. Good candidates include:

- Tasks that fit naturally into conversation, like data analysis, document review, or project coordination
- Communication and collaboration context, like message search results, conversation threads, or team member profiles
- Tasks with a clear start and end, like booking, ordering, or scheduling
- Information users can act on immediately
- Functionality that meaningfully extends Claude's capabilities